The top-level `name` in `marketplace.json` identifies a Claude Code plugin marketplace, and it is one of the file's required fields along with `owner` and `plugins`. Before you push the marketplace directory to a git host, set this `name` to something that other authors are unlikely to pick. The reason is that a user can't have two marketplaces with the same name.